CMEK setup for a Legacy ZDR organization on Claude Platform begins with choosing your setup page and includes an attach step. CMEK stands for customer-managed encryption keys, and Legacy ZDR for legacy zero data retention. In the attach step you switch the workspace to Standard data retention (30 days), attach your key, and accept the data retention terms. From the moment the key is attached, retention stays on for that workspace and can't be turned off.